To find out when an RBAC (role-based access control) Group was created, read `created_at`; to find out when it was last updated, read `updated_at`. Both values arrive as Strings in RFC 3339 timestamp format, and neither can be set, since they are read-only. The pair is exposed by `anthropic_beta_rbac_group`, a data source in the Anthropic Terraform provider, which is beta pre-release software.